**How to plan cleanup for files stored with the Claude Files API**

Uploads to the Files API are meant for reuse, so they stay in Anthropic's storage after the request that needed them. These steps set up cleanup for an application on the Claude API.

1. **Find every place that uses a stored file.** On the Claude API, the Files API is Available through both the Messages API and Managed Agents, each on all models. One upload may therefore be cited by `file_id` in a Messages content block, mounted in a Managed Agents session's sandbox, or referenced in a `user.message` event.

2. **Pick an ending for each file.** Retention stops in exactly two ways: the developer deletes the file explicitly, or the file reaches its configured expiration. Assign one of the two to every upload.

3. **Review what is stored.** The list operation, `GET /v1/files`, shows existing files. Listing and deleting are free, and file-related calls are limited to approximately 500 requests per minute.

4. **Expect a 404 after removal.** A request naming a `file_id` that doesn't exist returns a file-not-found error (404), so remove stale IDs from the application too.

5. **Record the data handling status accurately.** The data handling terms name `/v1/files` as the applicable endpoint and mark it "Not eligible" twice, once for zero data retention (ZDR) and once for HIPAA. Prompt deletion shortens how long a file is stored, but the status stays the same. For a developer who needs ZDR, uploads to `/v1/files` lie outside it, because the Files API holds files until they are deleted or expire.